A warehouse inventory clerk has two spreadsheet problems: he has forgotten how one lookup formula works, and his supervisor wants that formula replaced across all his files. Austin Lau of Anthropic uses this exact pair in his June 3, 2026 article to show where chat ends and Claude Cowork begins. "How do I VLOOKUP something?" belongs in chat, while "Go through my spreadsheets and change all the VLOOKUP to INDEX MATCH" belongs in Claude Cowork. A second pair draws the same line. Asking what to cover in a business review meeting is chat; reading the last three months of meeting notes in a Google Drive folder and building a QBR deck from a template is Claude Cowork. In each pair, the question goes to chat and the multi-step task goes to Claude Cowork.